A developer building on Managed Agents who wants faster or cheaper responses can't switch off Claude's reasoning, since thinking always stays on in that product. The available step is to lower effort on the agent's model. Getting an answer with no up-front thinking requires a different product: the Messages API endpoint `/v1/messages`, where select models, including Claude Sonnet 5.5 and Claude Haiku 5.5, accept a `thinking.type` value that turns it off.